Every few seconds, a background worker at a video-captioning startup fetches each open agent session just to see whether its token counts have moved. The same backend is already listening to each session's stream for the agent's replies.

With Claude Managed Agents (beta, header `managed-agents-2026-04-01`), that loop is unnecessary. The `session.usage` event delivers the same cumulative snapshot that fetching the session would give. It arrives on the session stream, and it is also present in the session's event history.

The snapshot contains the `usage` object (`Usage` in C# and Go), which covers token counts, server tool use, active time and list cost. If the session has a budget, the snapshot also includes `budget` (`Budget` in C# and Go). The worker can be replaced with a handler for `session.usage`, which is emitted on idle transitions and not at fixed intervals.